Before the staff meeting on new software, the IT coordinator at a nonprofit writes a short inventory for each add-on that colleagues have asked about. The fundraising team records its calls with tl;dv, an AI notetaker and meeting recorder for Google Meet, Zoom and Microsoft Teams, and wants Claude to work with those recordings. Her inventory has a column for exactly which operations the add-on makes available.

The tl;dv connector for Claude provides five tools, which its marketplace listing names as follows:

- `get-meeting-metadata`
- `get-meeting-notes`
- `get-meeting-transcript`
- `get-user-profile`
- `search-meetings`

Four of the names begin with `get` and one begins with `search`. That pattern fits the listing's description of the connector, which says that it gives Claude read access to the transcripts, AI notes, summaries and highlights that tl;dv has already captured. She copies the five names into her column.